`Anthropic profile login expired` is a Claude Code authentication error with two forms:

```text
Anthropic profile login expired · Re-authenticate your Anthropic profile
Login expired · Run /login to sign in again, or re-authenticate your Anthropic profile
```

It means Claude Code is authenticating through an Anthropic credential profile whose saved login credential has expired, and the profile has no refresh credential Claude Code can use to renew it. Each request is stopped locally, with no retry.